On a HIPAA-ready Enterprise plan, Security posture attestations in claude.ai are still stored. An attestation records how the organization stands on a security control, and Anthropic stores its fields, including the control, the value, the dates and the attesting account. Comments, the written answers that accompany attestations, usually cannot be saved on this plan. Where a comment was saved, Anthropic stores it.